**Q: What is RSVPify, and who is it meant for?**

RSVPify describes itself, on its Claude marketplace listing, as an event operations platform "built for organizers who need simplicity, speed, and powerful automation across the entire event lifecycle." The company says the platform spans online invitations, registration, ticketing and check-in. On event size, RSVPify says it handles everything from intimate gatherings to large-scale enterprise programs, so by its own account it targets small events as well as very large ones. RSVPify also has a connector in the Claude marketplace that lets Claude run event operations on the platform from within a conversation.